**`run_tools_eagerly` in the Anthropic Python SDK tool runner**

`run_tools_eagerly=True`, combined with `stream=True`, makes the tool runner start each tool as soon as the model finishes writing its call. By default, a reply's tools run after the loop body for that reply ends. A call that ran during streaming cannot be taken back. If the reply is then cut short, or the history is replaced, the model (`claude-sonnet-5-6` here) never gets the result and may request the same call again. Defer calls that are not safe to run twice, using `runner.defer_tool_call()`.

```python
runner = client.beta.messages.tool_runner(
    max_tokens=1024,
    model="claude-sonnet-5-6",
    tools=[list_files, delete_file],
    messages=[{"role": "user", "content": "Clean up the log files in /tmp/demo."}],
    stream=True,
    run_tools_eagerly=True,
)
```